An escape-room business is adding a booking assistant. Sketching the flow on a whiteboard, its developer gets stuck on three boxes: who notices that Claude wants a slot checked, who runs the check, and who sends the answer back.

In the Anthropic Python SDK, `client.beta.messages.tool_runner` (in the beta namespace) does all three. Every iteration over the runner sends one API request. If the response includes a call to one of the tools you supplied, the runner calls that tool, and the result is returned to the model in the next iteration rather than the current one.

```python
from anthropic import Anthropic, beta_tool

client = Anthropic()


@beta_tool
def check_slot(time: str) -> str:
    """Check whether a time slot is free.

    Args:
        time: The start time, for example, 18:00
    """
    return "free"


runner = client.beta.messages.tool_runner(
    max_tokens=1024,
    model="claude-opus-5-6",
    tools=[check_slot],
    messages=[{"role": "user", "content": "Is 18:00 available?"}],
)
for message in runner:
    print(message)
```